Enterprise-grade security was a customer requirement for one app-building platform, and running Claude on Google Cloud's Vertex AI supplied it, according to Anthropic's customer story. The platform's CEO, Amitay Gilboa, said Google Cloud helps the company gain trust with enterprise customers by letting them know that they are doing something new but in a safer environment. The company is Spring.new, which turns natural language prompts into custom applications.